**Onboarding step says "generate a Claude API key", but we went through Google Cloud Marketplace**

*Our internal checklist was written for the regular Claude API. We've now subscribed to Claude Models on Google Cloud (Anthropic managed). Where do I make the key for the new organization?*

Strike that step from the checklist. Claude Models on Google Cloud (Anthropic managed) works without API keys, and the Claude Console doesn't let you create them for the Anthropic organization that setup creates for your Google Cloud project.

Requests authenticate with a Google OAuth 2.0 access token in an `Authorization: Bearer` header instead. The SDK client can fetch it from Application Default Credentials, so a Python client needs no key argument:

```python
from anthropic import AnthropicGoogleCloud

client = AnthropicGoogleCloud()
```